**I uploaded a journal article PDF to Claude.ai. That's all it needs to recompute the authors' statistics, right?**

No, the PDF is only half of the required context. To verify a paper's statistics, Claude needs two things from you: the published manuscript, for example as a PDF, and the underlying raw or supplementary data, for example as XLSX files. The manuscript supplies the claims, such as the reported means, sample sizes and p-values. The data files are what Claude reruns each analysis on. Add the study's data files to the conversation in Claude.ai alongside the article, and Claude can then check every statistical claim and help you see how thoroughly the analysis supports the conclusions.